**Server tool cases are missing from the async sample programs**

The cases for requests that have server tools are extra handling that an async tool loop on the Claude Messages API needs when it uses server tools, the MCP connector or programmatic tool calling. The sample Python async tool loop doesn't contain them. The programs in the tutorial "Build an async tool loop" omit them as well, in every language. An application that combines any of those three features with slow custom tools answered as `status: "running"` has to add the cases to its loop.